A head of engineering at a fast-growing logistics startup is preparing a case for her board about AI coding tools. She wants to hear how other companies describe their own experience, in their own words.

Two recorded customer talks from Anthropic's Code with Claude London event, held on May 19, 2026, fit her need. Spotify presented "Coding is no longer the constraint: Scaling devex to teams and agents at Spotify." Base44 presented "From one person to 80: Scaling a hypergrowth engineering org with Claude Code." Both sessions were given by speakers from those companies rather than from Anthropic. Since her own organization is adding engineers quickly, she starts with the Base44 talk, whose title concerns growing an engineering organization with Claude Code, then watches the Spotify one. Both appear among the recordings at claude.com/code-with-claude/london.